"How well does this work in people who actually take it as directed?" A principal investigator wants that answer alongside the main result, which includes everyone randomized, even those who skipped half their doses.

The Per-Protocol (PP) population answers it. In the clinical-trial-protocol skill of Anthropic's anthropics/healthcare repository, PP means all participants who completed the study per protocol without major protocol deviations. To be included, a participant must have received a set share of planned intervention doses (the skill's example is ≥80%), completed all required efficacy assessments, and had no major protocol deviations affecting efficacy. Major deviations are the exclusion, so the protocol has to specify what counts as major.

The skill uses PP for supportive efficacy analysis, because it estimates the treatment effect under ideal adherence. The primary efficacy analysis uses the Intent-to-Treat population (all randomized participants), or its modified form if specified.